When the developer portal won't save a client secret or request header values on a published Claude connector listing, one cause is an OAuth client that Anthropic holds for at least one of the listing's URLs. Saving becomes possible after Anthropic removes that client or rechecks the listing. A listing that hasn't been published accepts the values, though publication waits on Anthropic's check. Either way, the developer sends the listing name and the exact server URLs, never the secret itself, to `directory@anthropic.com`.